Ownership of the storage decides which of two Anthropic arrangements a Claude workspace is on. If Sealed Safety Data goes to customer-owned storage, the workspace has Zero Data Retention (ZDR) through Enterprise Frontier Safeguards (EFS), a beta offering. If the workspace sits on Anthropic-managed storage, Anthropic holds its prompts and responses as encrypted copies, and EFS doesn't describe it. Staying on Anthropic-managed storage is what happens with Enterprise Data Controls.